**Q: I'm writing a Model Context Protocol server against the 2026-07-28 spec. When a client calls `resources/read`, what exactly do I have to put in the result object?**

The result type for `resources/read` is `ReadResourceResult`, and in the MCP 2026-07-28 schema it has four required fields: `resultType` (a string), `ttlMs` (a number), `cacheScope` (either `"public"` or `"private"`) and `contents`. The `_meta` field, typed as `ResultMetaObject`, is optional. An index signature also permits keys beyond these:

```ts
interface ReadResourceResult {
  _meta?: ResultMetaObject;
  resultType: string;
  ttlMs: number;
  cacheScope: "public" | "private";
  contents: (TextResourceContents | BlobResourceContents)[];
  [key: string]: unknown;
}
```

Returning only `contents` does not satisfy this type, because the two caching fields and `resultType` are required alongside it.